Inheritance is the default for Claude Tag settings, the values that control whether Claude is on in Slack and how it behaves. A channel inherits from two places: its workspace, and the organization's Slack defaults. An organization owner sets those defaults in claude.ai. When updating a channel with the Claude Tag API (beta, Claude Enterprise only), leave a setting alone if the channel is meant to follow the inherited value.